`CREW_RUNTIME=managed` is the setting that runs the claude-quickstarts pull request review crew on Claude Managed Agents instead of its default runtime. The crew is a set of Claude agents that find, prove and fix bugs in pull requests. With this setting, one more program has to be installed beyond the usual setup: `ripgrep`, which the search tools use in that runtime.

```bash
CREW_RUNTIME=managed
```